Midway through a session, a recipe site's content agent receives `{"restart": true}` from Claude where it expected something to execute. The developer needs to know what to do and what to send back.

In the Claude API's bash tool (`bash_20250124`), `command` is required unless `restart` is used, and this input asks for a new shell. Anthropic's Python example branches on it, where `content` is the `tool_use` block and `bash_session` wraps the long-lived process:

```python
if content.input.get("restart"):
    bash_session.restart()
    result = "Bash session restarted"
else:
    command = content.input.get("command")
    result = bash_session.execute_command(command)
```

The method behind the first branch is short:

```python
def restart(self):
    self.process.kill()
    self.process.wait()
    self.__init__()
```

It kills the shell, waits for it to exit, and reruns the constructor to launch another. No command runs, and "Bash session restarted" goes back as the `tool_result` content. The working directory, environment variables and running processes are gone afterward.